**Q: My research agent works nicely for single questions, but I want to ask follow-ups such as "dig deeper into that second finding." How do I give it memory in the Python Claude Agent SDK?**

Switch from the stateless `query()` function to `ClaudeSDKClient`, which maintains conversation history across multiple queries:

```python
from claude_agent_sdk import ClaudeAgentOptions, ClaudeSDKClient

messages = []
async with ClaudeSDKClient(
    options=ClaudeAgentOptions(
        model="claude-opus-5-5",
        allowed_tools=["WebSearch"],
        setting_sources=[],
    )
) as research_agent:
    await research_agent.query("What are the top AI startups?")
    async for msg in research_agent.receive_response():
        messages.append(msg)

    await research_agent.query("How are they funded?")
    async for msg in research_agent.receive_response():
        messages.append(msg)
```

The second question can refer to the startups from the first because both go through the same client. With two standalone `query()` calls, it would have no idea which startups you meant.